# Questions and answers on identifying keys in `anthropic_external_key`

The Anthropic Terraform provider's `anthropic_external_key` resource involves two kinds of identifier: the one that points to the key at the cloud provider, and the one that identifies the key config itself.

**How does the configuration point to an AWS key?**
It gives the key's ARN in `provider_config`, as in the provider's example usage, where the ARN is a sample value:

```terraform
resource "anthropic_external_key" "example_external_key" {
  provider_config = {
    aws = {
      kms_arn = "arn:aws:kms:us-east-1:111122223333:key/abcd1234-5678-90ab-cdef-000011112222"
    }
  }
}
```

**How does it point to a Google Cloud key?**
The nested attribute `provider_config.gcp` has one field, `key_name`, and its value is the full resource name of the Cloud KMS key.

**What does the config's own `id` look like?**
The `id` is read-only and takes one of two forms. It is a tagged ID with the prefix `ekey_`, or, on Claude Platform on AWS, an AWS KMS key's ARN.

**Which other attributes are read-only?**
There are three more: `attachment`, `created_at` and `updated_at`.

**Can Terraform take over a key config that already exists?**
Import is supported. The `terraform import` command takes the address of the `anthropic_external_key` resource followed by the external key's ID, shown here for the resource named `example_external_key`:

```shell
terraform import anthropic_external_key.example_external_key '<external_key_id>'
```